**Code review: adding a `commit` skill to a repository for Claude Code**

The change adds `.claude/skills/commit/SKILL.md`:

```yaml
---
name: commit
description: Stage and commit the current changes
disable-model-invocation: true
allowed-tools: Bash(git add *) Bash(git commit *) Bash(git status *)
---

Stage the current changes and commit them.
```

**On `allowed-tools`.** This field lets Claude use the listed tools with no approval prompt. The three space-separated Bash patterns cover `git add`, `git commit` and `git status`, so invoking `/commit` runs them without per-use approval. The scope matches the description. I checked it closely because Claude Code applies a project skill's `allowed-tools` even in a `-p` run in a folder that was never trusted. A checked-in skill can therefore grant itself broad tool access, and anyone about to run Claude Code in a repository should read these lists first. An organization that wants the field withheld from repository skills can set `allowManagedPermissionRulesOnly` in managed settings.

**On `disable-model-invocation: true`.** Keep it. It stops Claude from invoking the skill on its own.

**On the body.** There is no placeholder: no `$ARGUMENTS`, no indexed form such as `$1`, no named argument. Input is still delivered. Typing `/commit fix login typo` makes Claude Code append `ARGUMENTS: fix login typo` to the end of the skill content. To say what the input means, use `$ARGUMENTS`, which is replaced with whatever follows the skill name:

```text
Stage the current changes and commit them with this message: $ARGUMENTS
```